**`forceLoginOrgUUID` and Claude Console sign-in**

`forceLoginOrgUUID` is a Claude Desktop configuration key that holds organization IDs. On its own, it doesn't restrict **Sign in with Claude Console**, the browser sign-in used when Claude Desktop runs on the Claude API. If a user picks a Claude Console organization that the key omits, Claude Desktop 4.16336.0 or later writes a warning to `main.log` and uses the sign-in anyway. Refusing such a sign-in takes a second key, `enforceConsoleSignInOrgList`, on Claude Desktop 5.11492.0 or later.